Someone learning to call Claude for the first time needs to know how to get access, send a request, carry a conversation over several turns and set a system prompt. Lessons on those steps, together with temperature, streaming, controlling model output and structured data, are grouped in one module of Claude Academy's "Claude with Amazon Bedrock" course. The module is named "Working with the API".